**What does `accumulate_managed_agents_event` give back?**

*A teammate's Claude Managed Agents code calls this Python helper, and I figured it returned a running string. My concatenation isn't making sense. What is it really doing?*

It works on message snapshots, not strings. In the Python SDK (Managed Agents is in beta), `accumulate_managed_agents_event(snapshot, event)` folds an `event_start` or `event_delta`, the live preview events, into an `agent.message` snapshot. When the complete, buffered `agent.message` arrives, it replaces the snapshot. The helper doesn't store snapshots by event ID, so you keep them in your own map:

```python
previews: dict[str, BetaManagedAgentsAgentMessageEvent] = {}
```

To display a snapshot named `preview`, join its content blocks with `"".join(block.text for block in preview.content)`.